**`build-report-lite.mjs` is the fallback builder**

`shared/evals/report/build-report-lite.mjs` builds the HTML report for `/claude-api hillclimb`, the eval improvement loop of the claude-api skill, whenever the full viewer is not on disk. The full viewer lives at `shared/evals/report/build-report.mjs` and takes priority if it exists. Neither path is relative to the user's project: both are resolved from the claude-api skill's base directory. Either script runs under `node` or `bun`.